A travel planner pulls from two collections: polished destination articles that the team wants credited, and rough editor notes that it would rather not show as references. The developer switches attribution on for the articles, off for the notes, and the Claude API returns an error.

Both collections are being sent as `search_result` blocks, which hold your own text for Claude to cite, each with a `citations` setting. That setting is all-or-nothing within a request. Every search result must have citations enabled, or every one must have them disabled; a mixture is refused.

The planner therefore picks one value per request, either `"citations": {"enabled": true}` on all blocks or disabled on all of them. Because citations default to disabled, a block that simply omits the field counts as off, so it is worth checking that both code paths set it the same way.